Suppose one developer uses Claude Code heavily all month while colleagues use Chat only now and then. The colleagues lose no capacity as a result, since no pool of tokens was ever assigned for the team to share. Everyone's consumption is simply measured and charged to the organization at API rates. This is how usage applies across a team on a usage-based Claude Enterprise plan.